The Prompt engineering overview for Claude Platform collects general techniques for writing prompts, and those techniques raise the quality of Claude's multilingual output too. They complement the language-specific practices: stating the input and output languages explicitly, submitting text in its native script instead of transliteration, and taking cultural and regional context into account. A prompt for German or Arabic output benefits from both sets of advice.